If a workload can reach `api.anthropic.com` but not Okta, or Okta but not Anthropic, it cannot complete federation from an Okta service app to the Claude API. Each destination handles one step. Okta authenticates the workload and returns a signed JSON Web Token through the `client_credentials` grant at its `/v1/token` endpoint. Anthropic then takes that JWT and issues a short-lived access token in return. This token exchange is how Workload Identity Federation operates with Okta as the identity provider.